**A colleague told me Claude artifacts won't render unless Google's font servers are reachable. We'd prefer to keep them closed. Is he right?**

He's mistaken: the two hosts are optional. An artifact in Claude Desktop or claude.ai requests `fonts.googleapis.com` and `fonts.gstatic.com` when it loads a typeface from Google Fonts. With both blocked, artifacts still render, using fallback typefaces in place of the chosen font. Configure the block as a fast rejection and not a silent drop, so the font request fails immediately and doesn't delay the page's first render. JavaScript library hosts are a different matter, since a blocked library has no fallback and the parts of an artifact that depend on it stop working.